**I came across something called Market Researcher on claude.com. What is it, and what do I get out of it?**

Market Researcher is a plugin listed in the Claude marketplace on claude.com. You start it from a sector or a theme, and it produces four things: an industry overview, a competitive landscape, peer comps and an ideas shortlist. "Peer comps" is short for peer comparables, meaning a side-by-side comparison of similar companies. The listing sums up the plugin in one line: "Sector or theme to industry overview, competitive landscape, peer comps, and ideas shortlist." It also carries an "Add to Claude" button.